**Which Porkbun MCP tools actually modify my account?**

Six tools named on the Porkbun plugin's Claude marketplace listing make changes:

- `register_domain`
- `renew_domain`
- `transfer_domain`
- `update_auto_renew`
- `update_nameservers`
- `update_contacts`

The first three cover registering, renewing and transferring a domain. The three `update_` tools change auto-renewal, nameservers and domain contacts. For actions of this kind, the listing says that the Porkbun MCP server's write tools attach an Idempotency-Key so that retries never double-charge. It also says that per-key domain and IP allowlists let a user scope a key to exactly what an agent should touch. The server is Porkbun's official one and exposes the Porkbun v3 API.